A museum audio-guide company has three routes that call Claude: exhibit summaries, visitor questions and caption rewrites. Visitor questions feel slow, a newer model is on the roadmap, and the lead developer has no method for deciding how hard Claude should work on each route.

An effort sweep fits both problems. Effort is the Claude Platform setting for how many tokens Claude spends on a response, and a sweep sends one prompt at every effort level, then compares tokens and time. Two moments call for it: adopting a model and tuning a route.

For the slow route, the developer takes a real visitor question and sends it through the Claude Messages API at `low`, `medium`, `high`, `xhigh` and `max`, dropping any level the model lacks. Because each model is calibrated differently, the sweep is run again when the newer model arrives.